# Delimiting a summary with XML tags and a stop sequence

A program that asks Claude for a summary needs to know where the summary begins and where it ends. The Claude Cookbook summarization guide solves this in Python with two cooperating tools, and it keeps the same pattern for all of its later techniques.

The first tool lives in the prompt: Claude is asked to wrap its entire summary in `<summary></summary>` XML tags. The second lives in the request. A stop sequence is a string that ends generation, and passing `stop_sequences=["</summary>"]` to `client.messages.create` tells Claude to stop as soon as the summary is complete.

```python
import anthropic

client = anthropic.Anthropic(api_key=api_key)

def get_text(response):
    text_blocks = [block.text for block in response.content if block.type == "text"]
    if not text_blocks:
        raise ValueError(f"No text block in response (stop_reason={response.stop_reason})")
    return "".join(text_blocks)

response = client.messages.create(
    model="claude-sonnet-5-5",
    max_tokens=8192,
    messages=[{"role": "user", "content": prompt}],
    stop_sequences=["</summary>"],
)
summary = get_text(response).split("<summary>", 1)[-1].strip()
```

The two ends of the summary are handled differently. The closing `</summary>` tag never appears in the returned text, because the stop sequence trims it. The opening tag does appear, possibly with words in front of it, so the code removes it: `split("<summary>", 1)[-1]` discards everything up to and including `<summary>`, and `strip()` cleans the edges.

`get_text` gathers the text to be split. It concatenates all blocks of type `text` instead of reading `content[0]`, since a response may begin with a thinking block. When no text block exists, for example because thinking used the whole `max_tokens` budget, it raises an error.